Claude Opus 5.5, when asked for help with a concept that a person is stuck on, maps what the person already understands before it tries to explain anything. It asks diagnostic questions, meaning questions that probe what the person knows, until it finds the specific point where the reasoning breaks. The explanation is then built from that gap. In a Claude Academy example on Bayesian reasoning, the diagnostic question was a short scenario about a 99% accurate test for a disease affecting 1 in 1,000 people.